**The anthropic-sdk-python contributor notes mention a `next` branch. I believe my PR should still be opened against `main` in the public repo. Have I got that right?**

You have. According to the CLAUDE.md in anthropics/anthropic-sdk-python, pull requests target the default branch, and in the public repository the default branch is `main`. The guide's wording about the other branch leaves no room for exceptions: "Target the default branch, never `next`."

When you open a pull request against the public repository of the Anthropic SDK for Python, check that its target is `main` and change it if it shows `next`.